**Onboarding sequence for the Anthropic managed offering on Google Cloud**

The offering named Claude Models on Google Cloud (Anthropic managed) gives a Google Cloud project access to the Claude API, with Anthropic operating it. Onboarding has two stages. You set up your account, and then you make your first request. The account setup instructions are where you find the services to enable on your project, and the offering appears in the Google Cloud console as the option labeled **Anthropic managed**. That first request goes to `claude.googleapis.com`, at a URL that includes your workspace ID and ends in a Claude API path such as `.../invoke/v1/messages`.